**Temperature, top-k and top-p have no effect through the C# chat adapter**

Setting a temperature, a top-k value, or a top-p value changes nothing when a C# application on Claude API SDK v13 sends its calls through the `IChatClient` interface. Those settings are the `Temperature`, `TopK`, and `TopP` properties of `ChatOptions`, and all three are now ignored. The behavior arrived with v13, the release for API version `2026-10-21`, and applies to the adapters obtained from `AsIChatClient()`.